Plan-validate-execute is one pattern for adding a validation step to an Agent Skill: Claude writes a plan in a structured file such as `changes.json`, a script checks it, and only then are changes applied. It suits batch operations, destructive changes, complex validation rules and high-stakes operations. More generally, an effective Skill has validation or verification steps wherever an operation is critical, and it includes feedback loops for tasks where quality is critical. Authors should confirm both before sharing.